# Google MCP endpoints under Claude Tag's credential-minting block

With Claude Tag's federated agent access, Claude in a Slack channel can call Google Cloud APIs through a connected Google Cloud identity. Each such connection has a **Block requests that mint new credentials** setting, which is on by default and works on a best-effort basis.

Some Google APIs also serve a Model Context Protocol (MCP) endpoint, for example `https://bigquery.googleapis.com/mcp`. The block doesn't check which tool Claude calls at such an endpoint. Unless the block refuses the whole service, Claude can call any tool that IAM allows, including tools that create or read credentials or run commands.

Three controls, used together on each Google Cloud connection that applies in the channel, keep Claude from calling these tools:

1. **IAM.** Don't grant `mcp.tools.call` to the federated identity or its service account. Roles such as **MCP Tool User** (`roles/mcp.toolUser`), **Owner** and **Editor** include that permission.
2. **Allowed hosts.** In the **Edit connection** dialog, list the host of each service Claude needs instead of `*.googleapis.com` or `www.googleapis.com`.
3. **Path prefixes.** An MCP endpoint can share a host with the service's REST API, so list the REST paths Claude needs on each host.

A prefix should include the API version, as `/bigquery/v2/` and `/storage/v1/` do, because a shorter one such as `/storage/` can cover an MCP endpoint too. Uploads and downloads use separate paths, such as `/upload/storage/v1/`, `/download/storage/v1/` and `/resumable/upload/bigquery/v2/`.

Prefixes don't survive a reconnection. When an admin removes the identity and connects it again, the new connection has no **Path prefixes** limits until the admin sets them again.